A pip warning about PATH after running `pip install --user esptool` on Windows means the esptool executable went to `%APPDATA%\Python\Python3XX\Scripts\` and that folder is not on PATH, so other tools will not find the install. Provisioning an M5Stack device can still go ahead without changing PATH. The reason is a backstop in the cwc-makers plugin's m5-onboard skill: its `detect.py` script searches that Scripts folder directly.